**When the summary doesn't come back**

A developer's travel-planning chatbot shortens long conversations by requesting a summary on a side thread. Occasionally the response holds no summary, and she wonders whether to delete the old messages anyway.

She should keep them. Her pattern is background compaction, a beta on Claude's Messages API (header `compact-2026-09-04`) that builds a summary block while the chat continues. It applies the same `stop_reason` test as the regular compaction loop: swap only on `"compaction"`. Any response lacking a block leaves the history untouched. That request is no longer pending, so a fresh one may start.

With the Python SDK, where `pending` is the future for the compaction call and `sent` is the number of messages it held:

```python
if pending is not None and pending.done():
    summary = pending.result()
    if summary.stop_reason == "compaction":
        history[:sent] = [{"role": "assistant", "content": summary.content}]
    pending = None
```

Clearing `pending` in both cases allows the next attempt.